The clean-data-xls skill in Anthropic's anthropics/financial-services repository tells Claude to show the user a summary table before changing anything in the spreadsheet. This is the third step of its workflow, Propose fixes. The table has four columns:

| Column | Issue | Count | Proposed Fix |
|---|---|---|---|